A developer behind a language-tutoring app has made an encryption key in Azure Key Vault and wants Anthropic to use it for the app's data. He assumes that having a key is enough, and plans to hook it up that afternoon.

One step comes first on Claude Platform: his organization needs access to customer-managed keys (CMEK), the feature in which Anthropic encrypts your data with a key from your own key management service. There are three ways to get access:

- Get it through Enterprise Frontier Safeguards (EFS), which is in beta.
- Without EFS, contact your Anthropic account team.
- Apply for Enterprise Data Controls.

If the tutoring company doesn't plan to adopt EFS, either of the other two paths is open to it. Once the organization has access, an Organization Admin can attach the key to a workspace in the Claude Console.